**Decision guide: where a payee appears in the 1099 prep package**

The 1099 prep package is one of two documents defined by the tax-season-organizer skill in Anthropic's Small Business plugin. It is marked for accountant review and is not tax advice. These questions determine where the skill places each payee.

**How much was the payee paid?** At or above USD 600 for services, the skill counts the contractor as requiring a 1099-NEC form. A payee paid USD 400 to USD 599 goes into the near-threshold table instead, flagged for accountant review, with a note to verify that no additional payments were missed.

**What is the W-9 status?** A W-9 is the form a contractor needs to provide before filing. The 1099-NEC candidates table records its status as on file, missing or unknown, beside columns for payee name, total paid, data sources and notes. Contractors who still need to provide one also appear in a separate numbered action list, which gives the amounts paid and a reminder to request the form.

**Was the payee paid through PayPal or Stripe?** If so, the candidates table flags the payee with a note that the platform may issue its own 1099-K. The skill's payment processor note explains that PayPal and Stripe issue their own 1099-K forms. For contractors paid exclusively through those platforms, the accountant should confirm whether a 1099-NEC is also needed.

The package's summary totals these outcomes in four counts: contractors paid, those requiring a 1099-NEC, those missing a W-9 (with the January 31 filing deadline noted), and those near the threshold.